Guests at an escape-room venue get hints that appear on a wall display as Claude writes them. The developer assumes that switching to a backup model after a refusal means closing the stream, opening another and stitching the two together, and he has budgeted a day for it.

None of that is needed with client-side fallback, the beta Claude SDK middleware that retries refused requests on listed models. During a streamed request, it adds the fallback model's events to the stream that is already open. The display code keeps streaming as usual, and the final message names the model that served the hint.

One check has to stay. Some refusals aren't retried in a stream, so the app should still read the stop reason and have something to show guests when no hint arrives.